A token requested from `/oauth2/v1/token`, with no authorization server ID in the path, comes from the Okta org authorization server. Nobody outside Okta can validate such a token, because Okta does not publish the signing keys for it. That rules it out for Claude API Workload Identity Federation, where the Okta token is exchanged with Anthropic. The workload must get its tokens from an Okta custom authorization server, either the `default` one or a newly created one.